# The BetaTunnel object in the Claude API

The Tunnels API of the Claude API represents an MCP (Model Context Protocol) tunnel as a `BetaTunnel` object, and Create Tunnel (`POST /v1/tunnels`) returns one. The API is a research preview that needs the `anthropic-beta: mcp-tunnels-2026-06-22` header and may change without a deprecation period. The object has six fields:

```json
{
  "id": "id",
  "archived_at": "2019-12-27T18:11:19.117Z",
  "created_at": "2019-12-27T18:11:19.117Z",
  "display_name": "display_name",
  "domain": "domain",
  "type": "tunnel"
}
```

The values above are placeholders that show the shape. The fields fall into three groups.

**Identity.** The value of `type` is always `"tunnel"`. The `id` uniquely identifies the tunnel, and real identifiers begin with `tnl_`. The `display_name` is a label for people, 1 to 255 characters long. It comes back as null in two cases: when no name was set, and when the name is withheld. A null label therefore does not prove that the tunnel was never named.

**Routing.** The `domain` holds the hostname that Anthropic assigned to the tunnel. It decides which traffic uses the tunnel: an MCP server URL is routed through it when the URL's host is a subdomain of `domain`.

**Lifecycle.** Two RFC 3339 datetime strings record the tunnel's history. `created_at` is always a string and gives the moment of creation. `archived_at` gives the moment of archiving, and it is null for a tunnel that is not archived.